**Q: I'm new to on-call. When a deploy goes wrong, the On-Call Kit's deploy-rollout playbook has a checklist. I assume I go through it in order and can stop early once things make sense?**

That's right. The deploy-rollout triage reference in anthropics/oncall-kit, a fictional worked example, lists five first checks to run in order, and you stop when the timeline explains the symptom:

1. Build the timeline of what changed before onset.
2. Check whether the deploy pipeline itself is healthy.
3. Look at what the receiver sees, for any symptom where one system stopped talking to another.
4. If a hand-applied fix disappeared, check whether deployment automation re-applied its template over it.
5. Read one representative failure in full.